**The session record in Claude's Compliance API**

Anthropic describes Claude's Compliance API as the tool that security and compliance teams rely on to see how Claude is used across their organization. The stated purposes are audits and eDiscovery, and teams get this view without deploying separate logging infrastructure for each surface where Claude runs. When Anthropic extended coverage to Claude Cowork and Claude Code in August 2026, it said the change closed a gap, since sessions from those two products now show up alongside Claude chats.

The unit of data for Cowork and Claude Code is the session record. For every session, the API's session endpoints return one consolidated transcript that is hosted on the server. Prompts, responses and tool activity therefore come back together in a single record.

A session record holds two kinds of data.

*Session content* is the substance of the session. It has three parts:

1. Prompts and responses
2. Tool calls content, covering web and MCP calls
3. Skills and artifacts content, which is captured as transcript text

*Session metadata* identifies the user, the organization, the session and the time. It consists of:

1. The verified user ID and email address
2. The organization ID
3. Session IDs and per-message IDs
4. Timestamps

Identifiers thus exist at two levels, one for the session as a whole and one for each message within it. The same two-part structure of content and metadata applies whether the session took place in Cowork or in Claude Code.